**The Claude Meetings assistant in the compliance activity feed**

The Claude Meetings assistant is started for a meeting on a member's behalf, joins as a separate participant, and writes its notes to a Claude project. The Claude Compliance API (`GET /v1/compliance/activities`) logs its start as `meeting_assistant_started` and its stop, by a member or by the service, as `meeting_assistant_stopped`. `meeting_assistant_access_failed` means a request to start or stop it was refused. `meeting_notes_distributed` means its notes were distributed after the meeting, or could not be.